Gabriel is writing a runbook for night-shift support at a travel company. The entry is titled "Coding session won't open since we added our start-up program", and he wants a short list of things to look at.

The program is a corporate launcher, through which Claude Desktop on 3P starts Claude Code for Code sessions. A session doesn't start when Claude Desktop can't use it, and three causes belong in the runbook:

- **The launcher file or value**: the file is missing or isn't executable, or the value doesn't follow Claude Code's launcher value format.
- **The version the launcher runs**: Claude Desktop doesn't accept it and shows a card.
- **The checks on an SSH host**: the version check there, and a launcher that runs its own copy of Claude Code.

Other causes are possible, so Gabriel should mark the list as incomplete and add an escalation step.